To push AI adoption nationwide in Canada, TELUS gives businesses of every size a way to reach models like Anthropic's Claude. The vehicle is a generative AI platform the company first built for its own team members and opened to customers once it had succeeded internally. Anthropic's customer story about TELUS identifies that platform as Fuel iX.